Slack MCP appears under Communication in the MCP server reference of the claude-automation-recommender skill, which belongs to the claude-code-setup plugin in anthropics/claude-plugins-official. It is listed as best for Slack workspace integration. The skill recommends this Model Context Protocol (MCP) server when a team uses Slack and wants to send notifications, when deployment notifications should go to alert channels, and when updates need posting during incident response. In the reference's detection table, Slack webhook URLs in a codebase are the signal for it.